**How to list your organization's Connector Requests with curl**

A Connector Request collects the requests that members make in claude.ai's connector directory for one connector. These steps read them through the Claude API's Connectors API, a beta for Claude Enterprise organizations only (not Claude Platform or Claude Console organizations, and not organizations with HIPAA readiness enabled).

1. Choose a credential. Use an Admin API key with the `read:connectors` or `read:org_audit` scope, or a Compliance Access Key with the `read:compliance_org_data` scope. The compliance scope is accepted only while the Compliance API is enabled. Store the key in `ANTHROPIC_API_KEY`.

2. Send the request:

```bash
curl https://api.anthropic.com/v1/organizations/connector_requests \
    -H 'anthropic-version: 2026-10-21' \
    -H 'anthropic-beta: ce-connectors-2026-09-16' \
    -H "Authorization: Bearer $ANTHROPIC_API_KEY"
```

The `anthropic-beta: ce-connectors-2026-09-16` header belongs on every call. Without it the API answers `404`, just as it would for an endpoint that does not exist.

3. Read the result. The `data` array holds the Connector Requests, ordered from the most recently requested. A page has 20 items unless `limit` says otherwise, and `limit` accepts values from 1 to 100.

4. Fetch the next page. The response field `next_page` is a string or null. When it is a string, pass it back unchanged as `page`, because the cursor is opaque:

```bash
curl -G https://api.anthropic.com/v1/organizations/connector_requests \
    --data-urlencode "page=$NEXT_PAGE" \
    -H 'anthropic-version: 2026-10-21' \
    -H 'anthropic-beta: ce-connectors-2026-09-16' \
    -H "Authorization: Bearer $ANTHROPIC_API_KEY"
```